A screenwriting collaborator app recovered a broken conversation yesterday: one request asked the Claude API to discard the outdated reasoning, and it worked. The very next turn, sent to Claude Opus 5.6 without that instruction, failed with the same 400 error.

Nothing was repaired permanently. `prefix_mismatch_behavior`, the beta setting under `thinking.block_binding` (header `thinking-binding-controls-2026-08-01`), affects only the single request that includes it. The app's stored history still holds thinking blocks that fail the prefix check, because the system prompt before them differs from the one in place when Claude wrote them. While that change remains, those blocks are invalid on each later request that sends them, and Claude Opus 5.6 rejects such a request when the setting is unset. The app should remember that this conversation is in recovery and include `"drop_block"` on its later requests, knowing that dropping thinking can cost more.